`web_fetch` and `web_search` have different recommended permission policies in Claude Managed Agents (beta). For `web_fetch`, use `auto`, which has the server evaluate each call, because a URL the agent fetches can carry data to the site it points to. For `web_search`, use `always_ask`, which holds calls for approval, if the agent handles data you would not want sent in a search query, and `always_allow` otherwise. The `allowed_domains` list on `web_search` limits which sites results come from and does not limit what the query contains.